**Does Anthropic's ticket classifier switch to a different model or token limit when it's being evaluated?**

No. The deployment version and the evaluation version use the same model, token limit and effort. Each creates its Python SDK client with `anthropic.Anthropic()`, keeps the model ID for Claude Haiku 5.5 in a `DEFAULT_MODEL` constant, and passes `max_tokens=2048` along with low effort:

```python
client = anthropic.Anthropic()
DEFAULT_MODEL = "claude-haiku-5-5"

message = client.messages.create(
    model=DEFAULT_MODEL,
    max_tokens=2048,
    output_config={"effort": "low"},
    messages=[{"role": "user", "content": classification_prompt}],
)
```

Here `classification_prompt` is the prompt text with the ticket inserted. At `low` effort, Claude Haiku 5.5 handles simple, high-volume requests such as classification. The evaluation version differs in what surrounds the call: it checks the predicted label against the known one and returns token usage.